A teaching assistant is preparing a course repository and wants every student to open it and find Claude Code already installed in the same isolated environment.

A dev container with the Claude Code Dev Container Feature provides this. The assistant saves the following as `.devcontainer/devcontainer.json` in the repository:

```json
{
  "image": "mcr.microsoft.com/devcontainers/base:ubuntu",
  "features": {
    "ghcr.io/anthropics/devcontainer-features/claude-code:1.0": {}
  }
}
```

The `image` line should be replaced with the project's own base image. For a repository that already has a `devcontainer.json`, only the `features` block needs to be added to it. If that existing file builds from a Dockerfile, the `image` line is removed. The container then has to be rebuilt, and each student signs in by running `claude` in a terminal inside it.